**We disabled the account in our identity provider. Are we done?**

*Standard practice at my last job was to flip that one switch. Does it cut off Claude Enterprise access too?*

Don't count on it, because disabling the identity provider account by itself might not end claude.ai sessions that are already open. Work through three steps in this order:

1. Sign the person out of your identity provider.
2. Sign them out of Claude. The Admin API does this with `POST /v1/organizations/users/{user_id}/sign_out`, which is in beta.
3. Remove them from the organization, or disable their identity provider account if your organization requires single sign-on.

The third step is the one that keeps them out. A member who has only been signed out of Claude can sign back in right away.